**Setting a ceiling on monthly spending**

A small nonprofit uses Claude to tag photos in its local history archive. The volunteer developer wrote a script that counts requests and shuts the job down at a guessed number, and she'd like something sturdier. The archive uses Claude Models on Google Cloud (Anthropic managed).

Spend limits cover this need. In the Claude Console, `platform.claude.com/spending/spend-limits` shows the monthly cap of the organization's usage tier and lets her set lower limits. To restrict the whole organization, she sets **Monthly spend limit**. Until she does, that field shows the tier's cap, or **No limit set** if the tier has none.

A limit needs at least one recipient for spend limit emails, and the Claude Console asks for one if none has been added. Recent usage can take a few hours to count, so spending can pass the limit.